Listing Zoom users and looking up a single user are the two calls demonstrated in the Zoom plugin's Server-to-Server OAuth Redis pattern. Both go to the base URL `https://api.zoom.us/v2`: the list uses `/users`, and the lookup uses `/users/${req.params.userId}`. When either fails, the handler mirrors Zoom's status code (500 if no response status exists) and returns "Failed to list users" or "Failed to get user" along with the error data. The Express router holding them is `routes/api/users.js`.